Who maintains an agent determines how it should be defined in Claude Managed Agents. If a person edits and looks after it, the better choice is a definition file synced through the `ant` CLI with `ant apply`. If software needs to provision the agent programmatically, an equivalent exists in code: the SDK's `agents.create()` method does the same job as the file-and-sync approach.